**My code reads the first content block as text and broke after enabling fallback**

*No streaming, Claude API. Also, if the first model wrote half an answer, is it in there somewhere?*

In a non-streaming response under server-side fallback (beta header `server-side-fallback-2026-07-01`), the `fallback` blocks, which mark handovers between models, come at the start of `content`. The fallback model's content follows, so select blocks by `type` rather than by position.

The half answer isn't included. When the refusal comes partway through, the first model's output is dropped from the response, and the fallback model begins without it. You still pay for that output, and it is reported in `usage.iterations`.

One exception: if the request enables Resumable Messages, different rules decide which blocks stay in `content`.